Emails, letters, newsletters, social posts, website copy, presentations, reports and proposals are all client-facing materials that an advisor can have written or reviewed against the SEC rules governing investment advisers. Claude for Financial Advisors, a plugin of workflows in Claude Cowork, handles both tasks through its skill named compliance. The plugin is meant only for financial professionals, and its listing says that it does not give legal advice.